Beatriz reviews pull requests for an e-commerce team. Two of them show a passing security check with no review posted: a teammate's work-in-progress draft and an automated dependency bump. She nearly merges the second on the strength of that pass.

Her team uses the sample workflow from the Claude Security plugin's GitHub Actions guide, and in both cases the pass means nothing was scanned. A draft pull request opened from a branch of the repository goes through unscanned until someone marks it ready for review. A pull request from Dependabot also passes without a scan.

The two need different handling. For the draft, Beatriz waits until her teammate marks it ready for review. For the Dependabot update, she reads the changes herself before merging.